Before letting an assistant touch her client's ad account, freelance consultant Alejandra Yadav wants to know one thing: could a new campaign go live and start spending before she has looked at it?

The listing for Windsor.ai for Paid Media, a plugin in the Claude marketplace, addresses this directly. It says that for changes to ad accounts, Claude asks the user to confirm each one. It also says that new campaigns, ad sets and ads start paused or as drafts. So if Alejandra asks for a new Meta Ads campaign, she is asked to confirm the change, and what gets created begins paused or in draft form. Turning it on is a separate change, enabling it, which the listing says would also be put to her for confirmation.